**Q: Can I try out a couple of Claude Code subagents without creating any files? It's for a throwaway test.**

Pass them as JSON with the `--agents` flag when launching Claude Code. CLI-defined subagents last only for that session and aren't saved to disk, which suits quick testing and automation scripts. A single call can define several. On macOS, Linux or WSL:

```bash
claude --agents '{
  "code-reviewer": {
    "description": "Expert code reviewer. Use proactively after code changes.",
    "prompt": "You are a senior code reviewer. Focus on code quality, security, and best practices.",
    "tools": ["Read", "Grep", "Glob", "Bash"],
    "model": "sonnet"
  },
  "debugger": {
    "description": "Debugging specialist for errors and test failures.",
    "prompt": "You are an expert debugger. Analyze errors, identify root causes, and provide fixes."
  }
}'
```

In Windows PowerShell, wrap the same JSON in a here-string that opens with `@'` and closes with `'@`.